Yusuf's agent sometimes asks its loader tool for a skill called `pdf-tools`, which doesn't exist. The installed skills are `pdf-processing` and `data-analysis`, but the tool accepts any text as the name, and he has been patching the problem with fuzzy matching.

For a dedicated Agent Skills activation tool, meaning a tool such as `activate_skill` that takes a skill name and returns its content, the recommended fix is in the tool's schema. Yusuf should constrain the `name` parameter to the set of valid skill names, for example as an enum. In his case the enum holds `pdf-processing` and `data-analysis`. This prevents the model from hallucinating nonexistent skill names. One edge case needs separate handling: if no skills are available, the agent shouldn't register the tool at all.